**Q: If one of my prompt cache keep-alive calls to the Claude API times out, does it matter? The next one will cover it, I figured.**

It matters, because the 5-minute cache can expire first. In Anthropic's Claude Fable 5.2 tests, keep-alive requests went out with `max_tokens: 0` from a client that waited 30 seconds and never retried. It gave up on 3 of 886 of them, all in tests with 45-minute pauses. Each time, the cache expired and the following keep-alive request had to write the prefix again.

Two sessions were affected. Leaving them out, the 45-minute keep-alive mean was $0.65 per 5-issue session. Counting them, it was $0.73, which is $0.20 more than the 1-hour cache cost.